Think of the `fallback` block as a boundary for tool execution. In Resumable Messages, a Claude API beta that uses the `resumption-2026-10-08` header, this block appears when another model has taken over a turn that Claude refused. Any tool call that has no result and comes earlier than the block in the same `assistant` message is skipped by the API. The application has to match that behavior and never execute such a call, even though the call looks unanswered.